When a refused Claude request is retried on another model and that retry fails with a 400 error, the cause can be a setting that the fallback model rejects. Client-side fallback, the beta Claude Platform SDK middleware behind the retry, resends the settings of the original request. The error message names the offending field. Override that field with a different value, or drop it by giving it `null`, on the fallback entry, which is that model's item in the fallback list.